An ordinary chart upgrade is what a cruise-excursion company's engineer has in shell history. She needs the installer step to run again on Kubernetes after clearing a wrong address from the link between Claude Enterprise and the tour calendar.

For a Claude Enterprise MCP tunnel on plain Helm with a setup-issued server certificate, add `--set setup.force=true` after `-f values.yaml`, and fill in your recorded chart version and digest:

```bash
helm upgrade mcp-tunnel \
  oci://us-docker.pkg.dev/anthropic-public-registry/charts/tunnel:<chart-version>@<chart-digest> \
  -n mcp-tunnel \
  -f values.yaml --set setup.force=true &&
  kubectl -n mcp-tunnel rollout status deployment/mcp-tunnel &&
  kubectl -n mcp-tunnel get pods -l app.kubernetes.io/component=gateway
```

Prepare it before removing the stored domain and run it immediately afterward, since new pods can't start until setup passes. Substitute the install's name for `mcp-tunnel` if it differs. Argo CD works differently: start a full sync with no `setup.force`.